**Q: After updating a workspace rate limit, do I need a second call to read back the result? And will I need a new parser for the response?**

Neither is needed to see the updated entry. The Claude API's Set Workspace Rate Limits endpoint (`POST /v1/organizations/workspaces/{workspace_id}/rate_limits/{rate_limit_id}`) returns a `WorkspaceRateLimit` object, which is the targeted rate-limit group's entry with your request applied.

That entry has the same shape that this call returns:

```
GET /v1/organizations/workspaces/{workspace_id}/rate_limits
```

Code that already reads an entry from the GET call can read the update response too. The POST response covers only the one group you targeted. Although it reflects your request, the change itself takes effect within about an hour.